Claude Tag (Anthropic's beta Slack teammate) and Zeus (Insight Health's agent built on the Claude Agent SDK) investigated production alerts together, according to Anthropic's September 2026 article. They queried production data, checked it against the code and recent deploys, and compared it to past tickets, reporting progress in the Slack thread. After identifying the root cause, they opened a draft pull request and monitored the tests, and an engineer then reviewed and merged. Claude Tag's channel memory let it recognize a new complaint as a known issue with a fix pending, recall investigations from weeks earlier, and follow standing instructions unprompted.